`count_tokens`, the token counting method of the Claude Messages API, has no fixed tokenizer of its own. A tokenizer is the scheme that splits text into the tokens a model reads, and the method applies the one that belongs to the `model` named in the request. Send one prompt with `"claude-opus-4-6"` and again with `"claude-fable-5-2"`, and the two `input_tokens` values can differ, because Claude Fable 5.2 uses the tokenizer introduced with Claude Opus 4.7 and Claude Opus 4.6 predates it. Each value is an estimate tied to the model that was passed.